**Telling Claude when "now" is**

A phrase such as "24 hours from now" means nothing until "now" is pinned to a date and an exact time, and Claude without tools may have the date but lacks the exact time. Supplying both values is the job of a developer-written custom tool in the reminder project of the Claude Academy course "Claude with Google Cloud's Vertex AI". That tool is called "get the current date time".